**Q: We keep a folder of cURL smoke tests written for the Claude Messages API. What edits does each one need to work with Google's managed Claude?**

Two main edits to the request, since Claude Models on Google Cloud (Google managed) accepts something nearly identical to a Messages API call.

First, delete the `model` field from the JSON body. The Agent Platform endpoint URL you send the request to already names the model. Second, move the version: `anthropic_version` belongs in the body and is not passed as a header. A converted body looks like this:

```json
{
  "anthropic_version": "vertex-2023-10-16",
  "max_tokens": 1024,
  "messages": [{"role": "user", "content": "Hey Claude!"}]
}
```

API version `2026-10-21` is also a valid value there. Send the test to the Agent Platform URL ending in `:rawPredict`, or `:streamRawPredict` for streaming.